For someone who prefers a browser, the address is claude.ai/duet; for phones and desktops, there are downloadable apps for iOS, Android, and Mac. These are the ways into Claude Duet, the proactive work agent that Anthropic brought out of research preview on December 10, 2026. Whichever route a user picks, getting started continues with connecting the tools used for work, such as email and calendar, which the agent checks throughout the day.